**Q: I want my app to bring existing files into Zoom Docs and then check whether the import finished. Which scopes are involved along the way?**

Three Zoom Docs endpoints are relevant, and each has a plain scope and an `:admin` version in the granular OAuth scopes reference of the Zoom plugin from Anthropic's knowledge-work-plugins repository. Creating a file upload, which serves docs import or attachments, uses `docs:write:file_uploads` or `docs:write:file_uploads:admin`. Creating a new file by import uses `docs:write:import` or `docs:write:import:admin`. Getting file import status uses `docs:read:import` or `docs:read:import:admin`. The upload endpoint is listed under File Uploads, and the other two are listed under Import.